**How do I tell the Compliance API which Artifact I want to download?**

*Question:* I'm new to the Claude Compliance API and want to pull down the content of one specific Artifact. Where does the identifier go, and what does it look like?

*Answer:* It goes in the URL path. The Download Code Artifact Content endpoint is `GET /v1/compliance/apps/code/artifacts/{artifact_id}/content`, and `artifact_id` is its single path parameter. The value is a string holding the Artifact's tagged ID, for example `cart_abc123`. For that Artifact, the full request URL is:

```
https://api.anthropic.com/v1/compliance/apps/code/artifacts/cart_abc123/content
```

The endpoint streams the Artifact's current content as the response body. If no Artifact has that ID, or your API key cannot read it, you get a `404`.